A grant writer named Tobias imported a project into Claude Desktop on third-party (3P). His folder of past proposals is on the project, yet in a Chat conversation Claude can't read it, so he has been pasting excerpts by hand.

Chat reads a folder once the user adds it to the project in Claude Desktop and starts a new conversation. Two kinds of folder need an extra step: one that an import put on the project, and one that was on the project before Chat could read folders. The user adds such a folder to the project again.

Tobias adds the proposals folder again and starts a new conversation inside the project. Claude can then list and read the files, with read-only access. An administrator's `allowedWorkspaceFolders` list, if set, still limits which folders Claude reads.